Logs from a vineyard's harvest scheduler show clean exits and no errors, yet some schedules stop midway. The agent was still working when the client's loop ran out of events.

A Claude Managed Agents stream loop can finish early in two ways: the stream throws, or the server ends a quiet stream with no error. Only reaching a terminal event counts as done. Otherwise the client repeats the routine of opening the stream, listing history and deduplicating. This TypeScript function reports which happened (`handle` is the scheduler's own code):

```ts
async function follow(): Promise<boolean> {
  const seenEventIds = new Set<string>()
  const stream = await client.beta.sessions.events.stream(session.id)
  for await (const event of client.beta.sessions.events.list(session.id)) {
    if (!event.processed_at) continue
    seenEventIds.add(event.id)
    handle(event)
  }
  for await (const event of stream) {
    if (!('id' in event)) continue
    if (!seenEventIds.has(event.id)) {
      seenEventIds.add(event.id)
      handle(event)
    }
    if (event.type === 'session.status_terminated') return true
    if (event.type === 'session.status_idle' && event.stop_reason.type !== 'requires_action') return true
  }
  return false
}
```

A `false` result or a thrown error means calling `follow()` again.